Before quoting a client, a freelance developer named Tomás wants to know which parts of Zoom's meeting AI his code can reach, and by what route. The client has asked for summaries, live text during calls, and access to the assistant's side panel.

The Zoom plugin's AI Companion Integration guide, in Anthropic's `knowledge-work-plugins` repository, sets out API access feature by feature:

- Meeting summaries: yes, through the REST API.
- Meeting transcripts: yes, through the REST API's Cloud Recording.
- Real-time transcripts: yes, through the RTMS SDK.
- Conversation archives: yes, through the REST API.
- AI controls in a meeting: yes, through the Meeting SDK.
- AI Companion Panel: limited, archive only.

Tomás can quote summaries and live transcripts with a known method for each. For the panel, he has to tell the client that the guide marks API access as limited to archive only.